**Decision guide: limiting email and Teams access in Claude's Microsoft 365 connector**

For work or school accounts, there are three levels at which the connector can be limited. Pick the level by asking how broad the limit should be.

- **Everything off:** disable the connector in Claude organization settings. The result is a complete shutdown.
- **One capability off across the tenant:** revoke the matching Microsoft Graph permissions in the Microsoft Entra Admin Center. People who hold individually granted permissions are not covered by this change.
- **One capability off for a person's own chat:** that person toggles off the connector's tools during the chat.

When the middle level fits, choose the permissions by goal.

**Claude shouldn't read email.** Revoke `Mail.Read`, `Mail.ReadBasic`, `Mail.Read.Shared`, `Mail.ReadWrite`, `MailboxFolder.Read` and `MailboxItem.Read`. `Mail.ReadWrite` is on the list since it permits reading too, so the cost is that drafts, moving messages and labeling messages stop working as well.

**Claude shouldn't send or organize email.** Revoke `Mail.Send`, `Mail.ReadWrite` and `MailboxSettings.ReadWrite`. Sending, forwarding, drafts, moving and labeling are blocked, along with changes to categories, inbox rules and automatic replies.

**Claude shouldn't read Teams chats.** Revoke `Chat.Read`, `Chat.ReadBasic`, `ChatMember.Read` and `ChatMessage.Read`. Channel messages are separate and remain readable until `ChannelMessage.Read.All` is revoked too.

**Claude shouldn't send Teams messages.** Revoke `ChatMessage.Send`, `ChannelMessage.Send` and `Chat.Create`.

Each list names the permissions that the connector now requests for that access. A tenant's grant may hold others, so inspect it as well.